**`nullable` and other nonstandard schema keywords on Claude Opus 5.6**

`nullable` is an example of a nonstandard schema keyword, meaning one that isn't part of JSON Schema. With structured outputs or strict tool use, Claude Opus 5.6 returns a 400 error for most keywords of this kind. Remove or replace them when migrating, even if Claude Opus 5.5 accepts the same schema. Acceptance on the older model is no evidence that a keyword will pass on Claude Opus 5.6.